# Design Note: An Admin Tool for Claude API Telemetry Destinations

This internal tool lets operators edit telemetry destinations, the OpenTelemetry endpoints that receive an organization's spans, through the Claude API's beta endpoint `POST /v1/organizations/telemetry_destinations/{destination_id}`.

**Rename.** The form limits `display_name` to between 1 and 255 characters. An emptied text box is translated to `null`, which is how the API clears the name.

**Traces panel.** Saving sends only the settings the operator touched, since settings omitted from `traces` keep their stored values. A separate "Reset" button sends `{"traces": null}` and asks for confirmation first, because that puts every traces setting back to its create default.

**Disable switch.** Turning a destination off sends:

```json
{"state": {"type": "disabled"}}
```

The confirmation dialog states that deliveries stop and that spans produced while the destination is disabled won't arrive afterwards. Sending this to a destination that is already disabled leaves its `reason` as it was.

**Enable switch.** Turning it back on sends:

```json
{"state": {"type": "enabled"}}
```

Deliveries start again, but `delivery_health` isn't reset. The health panel therefore displays `last_error_at` and `last_success_at` next to `last_error`, so that operators can see when an error occurred.

**Concurrent edits.** Two operators can change the same destination at once. If another request modifies it while an update is running, the API answers with a 409 `conflict_error`. The tool handles that status by reading the destination again, refreshing the form with what it finds, and then retrying the update.